The Salesforce Development plugin includes hooks, which run at particular events, for six events in Claude Code. `PreToolUse` runs before a tool call, `PostToolUse` runs after a tool call, and `PostToolUseFailure` runs after a tool call fails. `SessionStart` and `SessionEnd` run when a session starts and ends. `Stop` runs when Claude finishes responding.